`error.details.error_code` is the location in the response body where the Claude API's Delete External Key endpoint reports its specific error codes. For this endpoint, which deletes an external key config, those codes are `external_key_in_workspace_policy` and `sandbox_egress_restricted`. They aren't the only possible failures: like any Claude API method, Delete External Key can also return the general HTTP errors.